**So I was rambling a long prompt into Claude Code with tap dictation and the recording cut out without me touching anything. Did I lose it all? Did it send half a thought?**

Neither happened. When a tap-mode recording in Claude Code's voice dictation stops by itself, the words you dictated remain in the prompt input, and they are not submitted.

To learn the cause, read the footer and look for the part of the message that begins with `dictation stopped`. For example, `dictation stopped at its 10m limit` means the recording hit 10 minutes.

If the text is complete as it stands, press `Enter` to send it. If you had more to say and haven't edited the words, place the cursor at their end and tap `Space` to record again.